**I learn better from presentations than from written guides. Are there Claude webinars for nonprofits?**

Four are linked from Claude Academy's Claude for nonprofits collection, and they are hosted on claude.com:

- "Claude for nonprofits: an admin's guide to data handling and AI policy"
- "Claude for nonprofits: a staff guide to making Claude useful on day one"
- "Claude for nonprofits: moving your workflow beyond chat"
- "Claude IT setup for nonprofits"

Going by the titles, the first is for admins and the second for staff who are just beginning. The third is about taking your workflow past chat, and the last addresses IT setup.